Ingrid builds a weekly report for an architecture studio showing which model each version of their drafting agent was set to use. Her script treats the model as plain text, and the column fills with unreadable nested output.

The report draws on List Agent Versions, the Claude API's beta Managed Agents endpoint at `GET /v1/agents/{agent_id}/versions`. In the example response, a version's `model` is an object, not a string:

```json
"model": {
  "id": "claude-opus-5-5",
  "effort": {"type": "low"},
  "inference_geo": "inference_geo",
  "speed": "standard"
},
"execution_identity": {"type": "service_account"}
```

Ingrid should read `model.id` for the model name. The `effort` field is itself an object, so its value sits at `model.effort.type`, while `inference_geo` and `speed` are strings. The `execution_identity` field is a top-level object on the version, outside `model`, and the example shows its `type` as `"service_account"`.